A clinical description, a symptom, a condition or a partial code is enough to begin looking for a diagnosis code in the ICD-10 MCP connector. The tool that accepts such searches, and serves as the connector's primary entry point, is `icd10_search_codes`. For one specific code, the description, billability, chapter placement and coding guidance come from `icd10_get_details`. Anthropic's Prior Authorization Review Skill lists both in its tool reference.